A dispatcher at a courier company has an idea for improving route handovers but no training in writing requirements. How does he get it in front of the product team? Anthropic's AI-native SDLC playbook gives five steps for turning an idea into `intent.md`, a markdown proto-spec.

1. He describes the problem to Claude in his own words; no formal language is required.
2. He brainstorms until the idea is concrete, while Claude asks the questions an analyst would ask about scope, users, constraints and what success looks like.
3. He asks Claude to write `intent.md` using the organization's template.
4. He corrects anything Claude misunderstood.
5. He commits the file to the shared, version-controlled home for intent, where author and timestamp join the record and the product owner picks the idea up.